# Questions and answers: storing `BetaPluginMarketplace` records

These answers cover the objects in the `data` array of `GET /v1/organizations/plugin_marketplaces`, a Claude API endpoint in the Plugins API. That API is limited to Claude Enterprise organizations; Claude Platform (Claude Console) organizations and organizations with HIPAA readiness enabled cannot use it.

**How is a record identified?** Its `id` carries the prefix `marketplace_`, its `type` is `plugin_marketplace` in every case, and `created_at` gives its creation time in RFC 3339 format.

**Can a stored name go stale?** No. A marketplace's `name` is fixed for as long as the marketplace exists.

**What does `owner` hold?** It holds either the organization or the member whose personal marketplace it is.

**Why is `default_installation_preference` null on some records?** Those are members' personal marketplaces. On an organization marketplace, the field is the organization-wide setting that a Plugin gets when it has no setting of its own: `required`, `auto_install`, `available` or `not_available`.

**Does a value in `last_sync_ended_at` prove that a synchronization succeeded?** It does not. The RFC 3339 timestamp marks the end of the most recent attempt to finish, and failed attempts count too. A repository marketplace on which no synchronization has run shows its creation time there. A marketplace that is not synchronized from a repository shows null.

**Should a database column for these fields be a closed enumeration?** A plain string column is safer for `source`, `sync_status` and `default_installation_preference`. The API returns a value that it does not yet name exactly as stored, so a response can contain something outside the known lists, and a strict column would reject the row.